A grocery delivery company runs three regional clusters, each with a dispatch service that Claude should reach. The operations developer would like all three to chain to a single certificate authority (CA) instead of tracking a separate one for each region.

With MCP tunnels in Claude Enterprise, sharing one CA across several clusters calls for your own certificates. A setup token doesn't allow it. Under that option, the setup component of the tunnel stack (the deployed tunnel software) creates and adds the CA.

She creates the CA herself, and an Owner or Primary Owner adds it in claude.ai. The stacks need a connect token but no setup token. Her remaining choice is the server certificate. With "your own CA", the setup component issues and renews it, and the CA key is in the deployment. With "your own server certificate", she handles it and the key stays in her certificate system.